A solo founder demos her coaching app to a friend. She clicks to join the Zoom meeting embedded in the page, and where the meeting should appear there is only an empty dark rectangle.

For a black or blank UI, the fast decision tree in the Zoom plugin's Meeting SDK runbook (in Anthropic's knowledge-work-plugins repository) lists three checks. The first is CSS and z-index: global CSS resets can break Zoom UI layouts, and overlays can hide the meeting container. The second is a mode mismatch, meaning that APIs from Web Client View (`ZoomMtg`) have been mixed with APIs from Web Component View (`ZoomMtgEmbedded`). The third is payload field hygiene: the join payload should carry only valid values, no undefined optional fields, and a meeting number normalized as a string of digits.